A freelance web developer named Tobiah works on an older laptop with little spare RAM. He often keeps several terminal sessions of his coding assistant open, one per client project, and he wondered whether each one had become any lighter on memory.

According to Anthropic's changelog, Claude Code uses less memory than it did before. The saving is roughly 40 to 70 MB per session. It comes from a change in how the program holds its own code: Claude Code loads code on demand, when it is needed, rather than keeping the whole bundle resident in memory.

Because the figure is given per session, Tobiah can expect each Claude Code session he opens to take roughly 40 to 70 MB less than it did when the whole bundle stayed loaded.